An app capturing shared screens with the Zoom Meeting SDK for Windows can learn when raw data is on or off. Values like `RawData_On` and `RawData_Off`, of type `RawDataStatus`, are delivered to the app's renderer delegate, the class derived from `IZoomSDKRendererDelegate`, when the status of the renderer changes. The method that receives them, as declared in the Zoom plugin's screen share example, is `onRawDataStatusChanged`:

```cpp
virtual void onRawDataStatusChanged(
    ZOOMSDK::RawDataStatus status
) override;
```